"Make the second paragraph shorter," types a user of a cover letter writing tool. For that request to make sense, Claude's earlier draft has to be part of the conversation. The tool's C# developer has been writing a hand-made loop that copies each piece of the reply into a new object.

The Anthropic C# SDK handles the conversion in one line. Each block in a Claude API response exposes its `Json`, and a `ContentBlockParam` (the request-side form of a content block) can be constructed from it. The resulting list becomes the `Content` of an `AssistantMessageParam`, the assistant's turn in the history.

```csharp
List<MessageParam> messages = [new UserMessageParam { Content = "Draft a cover letter for a baker." }];
var first = await client.Messages.Create(new MessageCreateParams
{
    Model = "claude-opus-5-6", MaxTokens = 1024, Messages = messages,
});

messages.Add(new AssistantMessageParam { Content = first.Content.Select(b => new ContentBlockParam(b.Json)).ToList() });
messages.Add(new UserMessageParam { Content = "Make the second paragraph shorter." });
```

`Select` and `ToList` need `using System.Linq;`.